PandaDoc's connector in the Claude Marketplace lists six tools for reading and finding documents. Four retrieve information about a document: `pandadoc_documents_status_get`, `pandadoc_documents_details_get`, `pandadoc_documents_summary_get` and `pandadoc_documents_content_get`. The other two, `pandadoc_documents_list` and `pandadoc_documents_search`, are for locating documents. Together they make up six of the eleven tools shown on the listing.